Connecting to an MCP server that sits in a private network became possible on the Claude Platform on May 19, 2026. A developer whose MCP servers ran in such a network had a dedicated feature for reaching them, offered at that point as a research preview. Its name is MCP tunnels.